**Which includes do I need for meeting chat in a Zoom Meeting SDK C++ app on Windows?**

Two headers are required, according to the Windows chat example in the Zoom plugin for Claude, which lives in the anthropics/knowledge-work-plugins repository:

```cpp
#include <meeting_service_interface.h>
#include <meeting_service_components/meeting_chat_interface.h>
```

Note the path on the second one: `meeting_chat_interface.h` sits under `meeting_service_components/`, while `meeting_service_interface.h` is included with no folder prefix. In the example, the header file for the chat event listener, `MeetingChatEventListener.h`, includes the chat interface header before it declares a class derived from `ZOOMSDK::IMeetingChatCtrlEvent`, the interface whose callbacks report chat activity such as new, edited and deleted messages.